An online retailer's Model Context Protocol (MCP) server generates a set of agent instructions for each product line on demand. The developer, Jonas, worries that he would have to produce every one of them up front just to answer a request for the catalog.

He does not have to. In the MCP Skills Extension proposal (SEP-2640, created 2026-04-23), `skills/list` is the method that enumerates the skills a server serves, a skill being a directory of workflow instructions for an agent. A server whose catalog is large, generated, or unenumerable for some other reason MAY answer with a partial listing or an empty one. Jonas still implements `skills/list`, since every server declaring the extension does, but it can return only some entries or none. Skills left out remain retrievable by URI through `skills/get`.